A developer on a warehouse inventory assistant has created a bucket in the company's cloud account and now wants a Claude Platform workspace to use it. She isn't sure how to make the bucket known to the Claude Console in the first place.

For Enterprise Frontier Safeguards (EFS), which is in beta, the bucket has to become a storage destination. A storage destination is a bucket that you connect under **Storage destinations** on the Data retention page in the Claude Console.

Connecting and assigning are two steps. First she connects the bucket under **Storage destinations**. Then she selects it for the workspace, under **Sealed Safety Data storage** for prompts, responses, and model reasoning encrypted in Anthropic's format, or under **Safety Case and Transcript storage** for the records her team can read. If the workspace uses both settings, she selects the same bucket for each.